Fatima maintains an internal chat bot at a ticketing company that posts a summary whenever a Claude Code access policy is removed. Today it announced "0 secrets deleted" for a policy that she knows held several.

Her bot reads one field and ignores its companion. In the Compliance API feed (GET `/v1/compliance/activities`), the `ccr_agent_proxy_profile_deleted` activity records the deletion of an agent proxy profile, a named bundle of access policy, which also deletes the credentials attached to it. `deleted_credential_count` counts those credentials on a best-effort basis. When `deleted_credentials_unknown` is true, the count could not be determined:

```json
{
  "type": "ccr_agent_proxy_profile_deleted",
  "deleted_credential_count": 0,
  "deleted_credentials_unknown": true
}
```

Here the 0 does not mean that the profile had no credentials, and no per-credential deletion activities were emitted either. Fatima changes the bot to check the flag first and post "count unknown" when it is true.